**Q: If Claude can't work out a brand's Facebook page for QuickDesign's `spy add`, does it stop trying at some point?**

Yes, it is told to stop. The `quickdesign spy add` command needs the brand's Facebook page in order to register it in Spy Brands, QuickDesign's competitor ad library. The QuickDesign skill gives Claude strategies for resolving that page, such as scraping the brand's homepage for a Facebook link and searching the web, and tells it not to loop on this step indefinitely. When the strategies fail, Claude should accept that the brand can't be added in that turn, tell the user so, and suggest that they get the Facebook URL manually.